`AGENTS.md` is an instruction file that repositories often keep for coding agents, and Claude Code (v2.1.277 or later) can use it as project instructions. Under the default setting, Claude reads it only when three files are all absent from the working directory and every directory above it: `CLAUDE.md`, `.claude/CLAUDE.md`, and `CLAUDE.local.md`. If any one of the three is present in that path, Claude loads the `CLAUDE.md` files and leaves `AGENTS.md` unread. The **Project instructions** setting in `/config` changes this default.